The `incident-investigate` skill, part of Anthropic's claude-tag-oncall plugin, prescribes how Claude reports an incident's severity. Claude states it as a guess, phrased in the org's own terms, and adds the one fact that would move the level up or down. It does not attach a confidence scale or a percentage to that guess; the skill's certainty words are kept for statements about the cause.